**Diagnosing an idle session with a clean event stream**

An idle Claude Managed Agents session (beta) with no error event can still be hiding a failure. When the session has memory stores attached and its self-hosted worker runs on macOS, look at the host. A worker that is unable to make a store's directory fails the work item without any error event reaching the session. On a Mac, that happens when nobody has completed the `/mnt/memory` setup, so run `ls -ld /mnt /mnt/memory` to see whether the link and directory exist.